If your company uses VPC Service Controls or domain-restricted sharing, a conversation with your Anthropic account team comes ahead of any setup work for offering Enterprise Frontier Safeguards (EFS, beta) to your own customers on Google Cloud. The setup itself calls for Terraform at version 1.9 or newer, `jq`, the `ant` CLI, and a gcloud CLI that you've signed in with `gcloud auth login`. Together, those four tools are the tooling prerequisite for EFS platforms on Claude models on Google Cloud (Google managed).